**Narrowing five add-ons down to one**

Hana, a freelance web developer, has five Claude Code mods on. Her debug log says `settings.read: refused to the engine`, so Claude Code discarded every `settings.read` hook's value, and the logged reason isn't in her code. She has been toggling mods at random and losing track of the results.

Claude Code's debug log supports an orderly search. She turns off one other mod (an administrator does this for a mod an organization deployed) and then follows these steps:

1. Start the session from the shell with `claude --debug-file ./settings-read-2.log`, followed by the flags the session started with. Use a new path each time.
2. Search that file for `refused to the engine`.
3. If the line is there, turn off the next mod and repeat. If it's gone, the last mod turned off refused the request, so it stays off.

Her third run comes back clean, which identifies the third mod.